# Questions about keeping matters apart in employment-legal

These answers concern the matter-workspace skill of the employment-legal plugin, published in Anthropic's claude-for-legal GitHub repository. A matter is a single client engagement with its own folder under `matters/`.

**What stops one client's files from being read during work for another?**
A flag named `Cross-matter context:` in the practice-level CLAUDE.md governs this, and its default value is `off`. While it is off, the instruction is absolute: a skill working in one matter never reads files in another matter's folder. According to the skill, providing that confidentiality guarantee is the reason the setting exists.

**Does switching the flag to `on` load every matter?**
No. Even with the flag `on`, the default is to load the active matter alone. Files in other matter folders may be read only when the user explicitly asks for that.

**What counts as an explicit request?**
The skill's own example is a user saying "compare our position on liability caps across the last five vendor matters". A request of that kind asks for a cross-matter view, which a skill may provide only if the flag is `on`.

**The intake asks for client, counterparty and related matters. Is that a conflicts check?**
It is not. Running a conflicts check is on the list of things the matter-workspace skill does not do. Conflicts remain the practitioner's or firm's job, and the intake captures what the user declares.